**Counting pods and hosts before extending an MCP tunnel**

Two Helm pods and one Docker Compose host add up to three, and three is as far as a single MCP tunnel in Claude Enterprise can go. Three Docker Compose hosts reach the same total, since each runs one client. The count spans every cluster and host that serves the tunnel, so it is not a separate allowance for each install of the tunnel stack. The things being counted are tunnel clients, at most three in all.